**Delete the old admin key first, or last?**

*Question:* When I replace a Claude Admin API key, my instinct is to delete the old one right away so nothing stale is left around, and then update my job. Is that the right order?

*Answer:* Reverse it. Deleting the old key is the final step, for Console Admin API keys and Enterprise Admin API keys alike. Create the replacement, switch your job to it, and check that its calls succeed before you remove anything. The new key goes in the `Authorization` header as `Bearer <credential>`, or in the `x-api-key` header. That check can catch a missing scope: if the key lacks one that an endpoint needs, the call returns `403 Forbidden`, and the error message names the scopes the endpoint accepts.